**Where does the token get added?**

Reviewing a design for connecting Claude in Slack to internal APIs, security engineer Elena draws the request path and stops at one box. She needs to know at which point the signed token joins the request.

For Claude Tag gateway requests, Agent Proxy attaches the identity token at the network boundary, outside the sandbox. The gateway, which is the service her company runs in front of its systems, receives that token as a JSON Web Token in the `Authorization: Bearer` header of every request.

On her diagram, Elena places the token step at Agent Proxy, not inside the sandbox. From there the gateway checks the token, decides what that agent may do, and forwards the request with the company's own credentials in place of the token.